**I have a CSV on disk that my Claude Managed Agents session should work with. What's the first step in Go?**

Upload it and keep the ID that comes back. Open the file with `os.Open`, then pass the open file as the `File` field of `anthropic.BetaFileUploadParams` to `client.Beta.Files.Upload`, in the Go SDK's beta namespace:

```go
csvFile, err := os.Open("data.csv")
if err != nil {
    panic(err)
}
defer csvFile.Close()

file, err := client.Beta.Files.Upload(ctx, anthropic.BetaFileUploadParams{
    File: csvFile,
})
if err != nil {
    panic(err)
}
fmt.Printf("File ID: %s\n", file.ID)
```

The returned `file.ID` identifies the upload. Mounting is a separate step: you supply that ID as `FileID` in a file resource, listed under `Resources` when you create the session with `client.Beta.Sessions.New`.